**Q: What would actually happen if I passed `agent_toolset_20260401` to the session tool runner? It's Claude Managed Agents on a `cloud` environment.**

The sandbox's commands would also run on your own machine, so never do it. On a cloud environment Anthropic runs the prebuilt agent tools, such as `bash`, `write` and `edit`, on the session's container. Handing that toolset to the SDK's session tool runner (Python, TypeScript, Go) means those commands execute locally as well.

What the runner should receive is your custom tools, the ones your application executes. Give it all of them that this client answers, with none left out, and keep the agent toolset off that list.